**Never set `prefix_mismatch_behavior` in my life. Safe to just swap Claude Fable 5.1 for Claude Fable 5.2?**

Only after you audit how your code builds requests. With the November 9, 2026 launch of Claude Fable 5.2 (`claude-fable-5-2`) and Claude Mythos 5.2 (`claude-mythos-5-2`), a request to either model that failed the prefix check while `prefix_mismatch_behavior` was unset got a 400 error. That held on every account, and Anthropic listed it among the changes from Claude Fable 5.1 that can break code.

Leaving the parameter unset therefore puts you in the affected group. Before switching, check whether your code changes any of these from one request to the next: `system`, `tools`, or earlier messages in the conversation.